**I'm on an Enterprise plan and I understand an admin has to enable the Cowork browser before we can use it. Is that right, and how does it work on other plans?**

Yes, that is right. According to Anthropic's changelog entry "Claude gets its own browser in Cowork", Enterprise admins turn the built-in browser on for their organization. For the other plans, the announcement described a rollout: at that time, the browser was rolling out to Pro, Max, Ultra and Team. The browser itself is in the Claude desktop app, where Claude uses it to check pages and fill forms during Cowork tasks without borrowing your Chrome browser.